To group parts of a Zoom Team Chat chatbot message and, if wanted, mark them with a colored sidebar, a developer nests them in a `sections` array and adds a hex color under `sidebar_color`. The sidebar is not required. The component that carries both properties has the singular type name `section`, according to the Message Card Components Reference in the partner-built Zoom plugin of Anthropic's knowledge-work-plugins repository.

```javascript
{
  "type": "section",
  "sidebar_color": "#ef4444",
  "sections": [
    { "type": "message", "text": "Database connection failed" }
  ]
}
```